OAuth authentication and Azure billing came together in one route to Claude models, which Anthropic launched on November 18, 2025. The route was meant for Azure customers, such as a company that already ran its workloads on Azure and wanted to add Claude. Anthropic named the offering Claude in Microsoft Foundry.